**We're upgrading our schema validator to a newer OCSF release. Will anything change for the Security posture events we map from Anthropic's Compliance API?**

It can. The Security posture mapping targets version 1.6.0 of the Open Cybersecurity Schema Framework (OCSF), so validating against any other version means checking every mapped attribute against that version. Two examples show why. In 1.6.0, the mapping copies the activity's `id` into `metadata.uid`. In OCSF 1.7.0, `metadata.uid` is the identifier of the OCSF event itself, and the identifier from the originating system goes in `metadata.original_event_uid`. OCSF 1.9.0 deprecates `actor.app_name`, which the mapping uses for a `system_actor`, in favor of `actor.application`. These are examples rather than a full list, so review the remaining attributes too.